Several Claude models power different features of a genealogy site, and the team lead wants one shared rule for how hard the model should work on a request. She asks where that rule is written down.

The topic is called effort, and Anthropic treats it as model-specific. Nearly every model's prompting guide covers it, under slightly different headings:

- **Effort calibration:** Claude Fable 5.2, Claude Sonnet 5.5 and Claude Opus 5.5
- **Effort levels:** Claude Fable 5.1, Claude Fable 5 and Claude Haiku 5.5
- **Effort:** Claude Sonnet 5.6 and Claude Opus 5.6
- **Effort and thinking-depth calibration:** Claude Sonnet 5 and Claude Opus 4.8

Her team should read the guide for each model in use. A technique that names one model counts as measured on that model, so it needs testing against the team's own evaluations before it is reused elsewhere.